Searching a research idea for flaws before becoming attached to it, and meeting it with skepticism where reverence would be the habit, is what the Intuition Pumps skill of Anthropic's bio-research plugin calls Reversal of Polarity. The skill also holds that comparing options leads to better decisions, so it advises working up several ideas side by side. That second principle is named Comparison Shopping.